**`/motion` in Claude Code**

`/motion [brief]` is a bundled skill in Claude Code that makes a new animation from your brief as a Claude Motion artifact.

```
/motion an explainer of how our deploy pipeline works
```

It is available in local sessions in the Desktop app and in Anthropic-hosted cloud sessions, but not in the terminal or IDE extensions. The skill requires Claude Code v2.1.323 or later and a Team or Enterprise account where the Motion template is available.